The guard `if block.thinking` on the `"thinking"` case lets a Python app print Claude's progress updates (its notes between tool calls) and pass over empty thinking blocks. Here `response` comes from a Messages API call in the Anthropic Python SDK with `thinking.display` set to `"updates"` and the `thinking-display-updates-2026-08-18` beta. The other two cases print tool names and ordinary text.

```python
for block in response.content:
    match block.type:
        case "thinking" if block.thinking:
            print(f"Update: {block.thinking}")
        case "tool_use":
            print(f"Tool call: {block.name}")
        case "text":
            print(block.text)
```